**An advisory just landed for an MCP server that lots of our staff run locally. What's the response plan?**

When a widely used local Model Context Protocol (MCP) server, or the SDK inside it, turns out to be vulnerable, an organization has four jobs:

1. Find every instance, using your inventory of MCP client configuration files from managed machines.
2. Block the server's egress (its outbound network traffic) at the proxy or firewall while you respond.
3. Rotate every credential that those client configurations passed to the server.
4. Push the fixed, pinned version through your approved channel.

Each job relies on something prepared in advance, so plan for this incident before it arrives. If the flaw is in an SDK, SBOMs (software bills of materials) tell you which servers were built on the affected version.